**The `type` field of `BetaManagedAgentsDeletedCredential`**

`type` is a field of `BetaManagedAgentsDeletedCredential`, the confirmation object that the Claude API's beta Delete a Credential endpoint returns after removing a credential from a vault. Its value is the string `"vault_credential_deleted"`. In the JSON body of the response, next to `vault_credential_id` and the deprecated `id`, it appears like this:

```json
"type": "vault_credential_deleted"
```